Shared request templates often hold sampling settings chosen for OpenAI, such as a temperature of 0.7 or a top-p of 0.95. Sent to `claude-opus-4-7`, a later Claude model, or Claude Mythos Preview by way of Anthropic's OpenAI SDK compatibility layer, either setting triggers a 400 error: 0.7 falls below 1, and 0.95 differs from the default of `0.99`. The remedy on Claude 4.7 and later models and on Claude Mythos Preview is to leave out both `temperature` and `top_p`.